A security analyst at a logistics firm noticed that colleagues were letting an AI assistant run code on their laptops, and she wanted that activity to appear in the same monitoring she used for everything else. Her question was whether her team's detection software could be placed where that code actually runs.

Anthropic announced on November 2, 2026, as a beta, that Claude Cowork supports endpoint detection and response (EDR) sensors. Claude Cowork runs code inside a virtual machine on the user's computer, and the beta lets admins run their own EDR sensor inside that virtual machine.

For the analyst, the step is an administrative one: her organization's admins place the EDR sensor in the Cowork virtual machine. The feature was announced as a beta, so she records it with that status in her plans.